On a wall display in a brewery group's IT room, the Claude Enterprise security tile carries the caption "settings last changed", and the time under it moves forward on every refresh. Nobody has touched a setting in weeks.

The caption is attached to the wrong meaning. The tile reads `evaluated_at` from the Compliance API's Security posture response, which lists an organization's security controls and how each is rated:

```json
"evaluated_at": "2027-02-09T09:00:02.417305Z"
```

`GET /v1/compliance/organizations/{organization_id}/security_posture` evaluates every control when it is called, and `evaluated_at` is that time. It describes the call, so each refresh of the tile brings a later value. A correct caption is "evaluated at". The developer should also avoid treating the timestamp as a guarantee that everything up to that instant is included, because a change from the last few minutes might not show in the results.